**Q: I'd rather not stand up infrastructure. Don't I have to deploy the PubMed and NPI lookup servers myself before Claude for Healthcare can use them?**

No. Those are hosted and need no setup. The Claude for Healthcare plugin connects five hosted MCP (Model Context Protocol) servers:

- CMS Coverage
- ICD10 Codes
- NPI Registry
- Clinical Trials
- PubMed

The plugin references them from its `.mcp.json` file, which sits in the `plugins/healthcare/` folder of the anthropics/healthcare repository. Each of the five has its own hosted URL. The plugin also includes two other servers, Contracts Analyzer and FHIR, which differ from these five in that they are bundled with the plugin and run locally over stdio.